**How long do I wait before escalating a missing attestation event in the Compliance API's daily Security posture comparison?**

For two mismatches, the wait is 15 days, the reach of the daily re-read of the Activity Feed. The first is decision-table row 10: the endpoint shows an `attestation`, but you have no stored activity for the control, or every one is older than `attested_at`. The second is row 11: `status` is `failed`, `current_value` is `null`, and your store lacks an attestation as `control_failed`. Read the feed again, and only if nothing arrives within 15 days, store a placeholder (a stand-in record for the missing activity) and flag it. Your first run for an organization is the exception: store the placeholder immediately, without review.